It is tempting to ship a change without testing quality when it seems only to alter what users see during a wait. For latency work on the Claude API, no kind of lever skips the eval, the run that checks whether results on the application's tasks still hold up. The rule covers changes aimed mostly at perceived waiting time as well as those that cut real duration. Streaming, the thinking configuration's `display` field and eager input streaming for tools are the levers of the perceived-wait sort, and all three get evaluated.